Update Slack Workspace is a beta organization endpoint of the Claude API for Claude Tag that changes the settings a Slack workspace stores. The update is partial. A setting left out of the request stays unchanged, and a setting sent as null is cleared, so the workspace inherits it. If any value is refused, no setting in the request is stored.

```
POST /v1/organizations/claude_tag/slack_workspaces/{id}
```